**Say I run 100 test tickets through a Claude API classifier. What would sample success criteria look like at that size?**

Anthropic's example thresholds are both framed around 100 tests. For accuracy, the sample benchmark is 95 percent, so 95 of the 100 predicted intents match the actual ones. For cost per classification, the sample benchmark is relative: a 50 percent reduction on average, across the 100 tests, compared with your current routing method.

Checking the cost target therefore requires knowing what your existing method costs per ticket. On the Claude side, cost is calculated from the input and output tokens of each call, which the Python SDK reports in `message.usage`. Both figures are examples, so set thresholds that fit your own requirements.